Persona tags are attached to each conversation starter, the suggested opening questions in the Sales/BD template of the S&P Global plugin's tear-sheet skill. A tag names the role the question suits, for example (CTO), (CFO), (CDO), (Head of Data), (VP Engineering) or (Head of Procurement). The template explains that a rep meeting a CTO needs a different opener than one meeting a CFO. If the user specified whom they are meeting, Claude is told to generate starters for that persona only.